For a geography quiz server, Lucía needs a test fixture that imitates what the client sends back after running her server's question through a model. She has been guessing at field names.

The shape comes from the Model Context Protocol (MCP). A client answers `sampling/createMessage` with a `CreateMessageResult`, and a text answer looks like this:

```json
{
  "role": "assistant",
  "content": {
    "type": "text",
    "text": "The capital of France is Paris."
  },
  "model": "claude-3-sonnet-20240307",
  "stopReason": "endTurn"
}
```

Here `model` names the model that generated the message, and `"endTurn"` marks the natural end of the assistant's turn. The final answer after tool use has the same form, a text block with `stopReason` set to `"endTurn"`, so Lucía can reuse the fixture with different text. As of protocol version 2026-07-28, the type is deprecated (SEP-2577) and remains for at least twelve months.